The `list_cost` that a Claude Managed Agents session reports is rounded to the nearest cent, so it can differ from the exact amount by up to half a cent either way. Session budget enforcement compares exact amounts. As a result, a session whose reported `list_cost` equals its cap may not be paused yet. Code that needs to know the cap was reached should rely on `stop_reason: budget_reached` or on the 400 returned for a `user.message` event.